One MCP connection, pointed at mcp.realize.com, plus seven named components make up what a user gets when adding the Realize Plugin to Claude. The connection is called the Realize MCP. The components are accounts for finding accounts, campaigns for inspecting campaigns, diagnose-tracking for the Taboola Pixel, discovery for lookups, manage-campaigns for writes, optimize-campaign for performance problems, and realize-analyst for routing natural-language requests.